**Q: A pagination cursor that worked earlier now returns an error from the MCP server. Can I keep the pages I've already cached and retry only the failed one?**

The recommended recovery is to start over. Under the Model Context Protocol proposal SEP-2549 (created 2026-04-09, status Final), when a cursor becomes invalid, for example when the server returns an error for a previously valid cursor, the client SHOULD discard all cached pages and re-fetch the list from the beginning.

For a paginated `tools/list` result, whose pages are linked by the `nextCursor` value, that means dropping every cached page and calling `tools/list` again without a cursor. As SEP-2549 is a historical record of the accepted design, refer to the current MCP specification for authoritative requirements.